**Q: I manage litigation in-house. What does Claude for Legal offer for subpoenas, holds and chasing our outside firms for updates?**

Each of those has its own command in the litigation-legal plugin of Anthropic's Claude for Legal repository.

For a subpoena, `/litigation-legal:subpoena-triage` works through scope, burden, privilege and a plan. Legal holds go through `/litigation-legal:legal-hold`, which supports four actions: issuing a hold, refreshing it, releasing it, or reporting on holds. Updates from firms are the job of `/litigation-legal:oc-status`, which handles weekly status-request emails to outside counsel.

Anthropic states that every output from these plugins is a draft for attorney review, and that the plugins use conservative defaults on privilege and subjective legal calls.